**Q: Beyond saving the chats, what trail do agents and coding tools leave at an investment firm using Claude?**

Anthropic's guide "The AI investment firm" names two things beyond archiving prompts and responses. First, agents log the reasoning behind what they produce, so the record includes how an output was reached as well as the output. Second, Claude Code, Anthropic's coding tool, runs with per-user attribution and sandboxing. Per-user attribution ties activity to the individual who ran it, and sandboxing confines the tool to an isolated environment.

Both points fall under the guide's control titled "Everything is recorded."